When more recent built-in knowledge matters, the later reliable knowledge cutoff in the current Claude lineup, October 2026, points to Claude Sonnet 5.6 or Claude Opus 5.6. The earlier date of June 2026 applies to Claude Haiku 5.5 and Claude Fable 5.2. Context size won't decide the choice among these four models, because each holds 1M tokens and each caps synchronous Messages API output at 128K tokens.